"Change strategy to LIFO," a startup's CFO types into Claude Code between meetings. She expects it done at once, yet Claude asks her to confirm before touching anything.

That pause comes from the tres-cost-basis skill in the TRES Finance plugin. The skill instructs Claude: "Always confirm with the user before executing." The reason is the reach of the change. The cost basis strategy, the method that decides which lots are sold first, affects all future cost basis calculations, and changing it requires a recalculation.

Once she agrees, Claude runs the `updateCostBasisStrategyByDate` mutation. After a successful change, the skill has Claude ask a second question: whether she wants to trigger a cost basis recalculation, which is done with the `triggerCostBasis` mutation.